Some Claude API requests can be missing from your OpenTelemetry traces while others from the same workspace arrive normally. One cause lies in the trace context that the client sent. A request marked as not sampled produces no API span at all. To check for this, inspect the request's `traceparent` header and see whether its sampled flag is turned off.